**Other SDKs show a zero-argument constructor for Claude Platform on AWS. Is Go the same?**

No, the Go constructor takes two arguments: a context and a config struct. Install the Anthropic Go SDK with:

```
go get github.com/anthropics/anthropic-sdk-go/v2
```

Import its `aws` subpackage under the alias `anthropicaws`:

```go
import anthropicaws "github.com/anthropics/anthropic-sdk-go/v2/aws"
```

The client comes from this call, where `ctx` is your context:

```go
anthropicaws.NewClient(ctx, anthropicaws.ClientConfig{})
```

Here the `ClientConfig{}` struct is empty, so the two required values must be in the environment: the AWS region in `AWS_REGION` and the workspace ID in `ANTHROPIC_AWS_WORKSPACE_ID`. Neither has a fallback. Requests use bare model IDs such as `claude-opus-5-6`.